**How do I test that Claude Tag can actually reach Amplitude now that I've added the connector?**

Open a new thread in a channel where the Amplitude connector is on and ask Claude something simple:

```text
@Claude can you reach Amplitude? List a few of our event types.
```

Once the connector is live, Claude answers with event types pulled from Amplitude. The check is identical whether you connected with a project API key and secret key or by signing in as an Amplitude user. A fresh thread is the cleanest place to try it, since new threads pick up the connector on their own, while in an existing thread you have to ask for Amplitude by name.